Instrumentation and test mocks that patch `httpx` need the same repair on `anthropic` Python SDK 1.x, whose requests go through the fork `httpx2`, but in different spots. Tracing in a running application is fixed in the entry point's opening lines. A pytest suite is fixed by an early plugin that runs ahead of the test modules, `pytest-httpx` and `respx`. Neither case calls for a package named like `*-httpx2`, and such a name should be confirmed as a real, populated release before anyone relies on it. Both spots hold `httpx2.alias_httpx()`.

```python
import httpx2

httpx2.alias_httpx()
```